Claude Fable 5.2 and Claude Mythos 5.2 have identical fast mode coverage. Fast mode is the faster inference configuration, and for these two models it is available through the Messages API on:

* the Claude API
* Claude Models on Google Cloud (Anthropic managed)
* Claude Models on Google Cloud (Google managed)
* Microsoft Foundry (hosted on Anthropic)

Neither model is listed for fast mode on Microsoft Foundry (hosted on Azure), and neither is listed for it in Managed Agents on any platform.